**Quick one: what extra does `format=full` get me on GKE specifically?**

Three additional claims. When a pod on Google Kubernetes Engine (GKE) with Workload Identity asks the metadata server for its Google-signed identity token and includes `format=full`, the token also carries:

- `google.compute_engine.project_id`
- `google.compute_engine.zone`
- `google.compute_engine.instance_name`

These come on top of the `email` claim, which is the usual reason to send `format=full` when federating to the Claude API. They are useful on the Anthropic side: a Workload Identity Federation rule can reference them in its `condition` matcher, a Common Expression Language (CEL) expression, to scope Claude API access to a specific cluster or node pool. One such expression is `claims.google.compute_engine.project_id == "my-project"`.